**A user wrote "let's talk through the trends in my spreadsheet" and our spreadsheet Agent Skill jumped in. The topic matches, so is that even a defect?**

Yes. It's a failure of triggering accuracy, the evaluation dimension that asks whether a Skill activates for the right queries and stays inactive for unrelated ones. This user only wanted to discuss data, and a Skill that fires on every mention of a spreadsheet misses the second half of that test. When you see trigger accuracy declining, update the Skill's description or its instructions. That user's message also makes a good should-not-trigger query for the Skill's evaluation suite. Require the full suite to pass before promoting the revised version.